**Leaving standalone Claude Design under the HIPAA-ready configuration**

Claude Design now lives in Claude, where designs are artifacts, and the standalone site closes on December 14, 2026. Organizations with the HIPAA-ready configuration follow their own rules for the change, which replace the general rules about sharing and about who can move design systems.

Projects can move once an owner turns on Artifacts and Design, and each one arrives private to its owner. A design system moves only when an owner also turns on Design systems and uses "Move everything," the command that moves the whole organization's work.

Coverage is the main caution. After accepting the terms, an owner can turn on Claude Docs, Slides, Design, Dashboards, and Motion in Organization settings > Artifacts. The organization's BAA (business associate agreement) doesn't cover these artifact types. It also doesn't cover moved projects, moved design systems, or standalone Claude Design, so PHI (protected health information) must stay out of all of them.

Downloading differs too. Other users can click "Download" on the standalone home page and then "Download everything" to get the files of every project they own, without chats or comments. With the HIPAA-ready configuration, projects are downloaded one at a time:

1. Open the project in the standalone version.
2. Click "Share," or "Export" if the project has already moved, and choose "Project HTML." A slide deck lists it under "More formats."
3. Leave "Project archive" selected and click "Export."

The result is a .zip file holding every file in the project. The download is free and doesn't count toward usage limits.